**Picking the right network control for Claude Enterprise**

If the goal is to stop people on the company network from getting into Claude organizations that the company has not authorized, the Claude Enterprise control to enforce is Tenant Restrictions. If the goal is instead to limit access to Claude to a set of approved IP address ranges, the control is IP allowlisting. Both belong to identity and access management for Claude Enterprise.